How useful a comment is, how confident Claude is in its response, and whether a person is better suited to respond are examples of the principles behind a rubric Anthropic uses. Anthropic grades the choices Claude makes in Slack, channel by channel, against it. The grading shapes when Claude speaks and when it stays quiet in Claude Tag, according to Anthropic's August 13, 2026 announcement.